**My MCP App renders fine, but Claude never prompts me to approve my view's tool and never runs it. Is my code broken?**

Not necessarily. First rule out the known causes of Claude finding no tools in a view. One is asking for the change in the same message that opened the app, because Claude receives the first view's tools with your next message. Another is passing `app.registerTool` an `inputSchema` that is a plain object and not a schema object.

If none of the known causes applies, your organization may not have access to app tools, the tools a view registers for Claude to call. In such an organization the rest of the view continues to work, so keep your app functional without app tools.